**Broader defensive access and open-source hardening: the initiatives behind them**

Making frontier models' defensive capabilities available to more people and organizations, and helping the open-source community harden projects against attack, were efforts Anthropic said it was continuing on August 21, 2026. It tied those efforts to four initiatives announced that day: building Claude Mythos 5 into partners' security products, running Claude Security scans on Claude Mythos 5, launching the Defender Advantage Fund (0xDAF), and expanding the Cyber Verification Program.